An open-source maintainer, Odile, is writing a short onboarding note and wants to describe, step by step, what happens after someone types a question about a repository into a sample agent.

The Observability Agent in Anthropic's claude-cookbooks repository, built with the Claude Agent SDK, documents this order in its communication flow diagram. The user sends a query about a repository. The agent connects to the GitHub MCP server via Docker and requests data. The MCP server fetches the information from the GitHub API, receives it, and passes results back to the agent, which displays the answer to the user:

```mermaid
    User->>Agent: Query about repo
    Agent->>MCP: Connect via Docker
    Agent->>MCP: Request data
    MCP->>API: Fetch info
    API-->>MCP: Return data
    MCP-->>Agent: Process results
    Agent-->>User: Display answer
```

Odile can turn these seven lines directly into seven numbered steps.